How does TypeScript learn that `response.parsed_output` is `{ email: string } | null` when Claude's structured output was requested with a plain JSON schema? It infers the type from the schema, provided the schema passed to the SDK helper `jsonSchemaOutputFormat()` is declared with `as const`.

```typescript
const format = jsonSchemaOutputFormat({
  type: "object",
  properties: { email: { type: "string" } },
  required: ["email"],
  additionalProperties: false
} as const);
```

The inferred type includes `null`. When the schema is imported or generated, `client.messages.parse()` types `parsed_output` as `unknown`.